# Account and plan conditions for four Claude Code commands

Some Claude Code commands depend on your account, subscription or organization. The conditions below are worded differently for each command and aren't interchangeable.

**Voice dictation needs a Claude.ai account.** `/voice [hold|tap|off]` toggles dictation, or enables it in the specific mode you name.

**Pulling a cloud session needs a claude.ai subscription.** `/teleport`, also typed `/tp`, shows a picker and then loads the conversation from the cloud session into your terminal.

**Onboarding share links are for claude.ai subscribers on Team and Enterprise plans.** `/team-onboarding` builds a guide from your Claude Code usage history, looking at sessions, commands and MCP server usage over the past 30 days. The output is markdown that a teammate can paste as a first message to get set up quickly. On those two plans, the command can additionally return a link that teammates open directly in Claude Code.

**Whiteboards need a template that the organization can switch off.** The `/whiteboard [brief]` skill makes a new whiteboard from your brief as a Claude Whiteboards artifact:

```
/whiteboard a service map of the checkout flow
```

Three things must be true: Claude Code is v2.1.323 or later, artifacts are available in the session, and the Whiteboards template is available on the account. When your organization has that template off, `/whiteboard` doesn't appear at all, and the fix is to ask an Owner to turn it on.